# How to Write Syntax Validators for Claude's Code Output in Python

This procedure builds the code grader used in code-based grading, the part of a Claude API prompt evaluation that checks whether generated Python, JSON or regex output parses.

**1. Import the three parsers.** You need `ast` for Python, `json` for JSON and `re` for regular expressions.

**2. Write one validator per format.** All three strip the text, try to parse it, and return 10 when parsing works or 0 when it raises an error. They differ in the call they make and the exception they catch.

```python
import ast
import json
import re

def validate_json(text):
    try:
        json.loads(text.strip())
        return 10
    except json.JSONDecodeError:
        return 0

def validate_python(text):
    try:
        ast.parse(text.strip())
        return 10
    except SyntaxError:
        return 0

def validate_regex(text):
    try:
        re.compile(text.strip())
        return 10
    except re.error:
        return 0
```

`validate_json` loads the text with `json.loads` and treats `json.JSONDecodeError` as failure. `validate_python` turns the text into an abstract syntax tree with `ast.parse` and treats `SyntaxError` as failure. `validate_regex` compiles the text with `re.compile` and treats `re.error` as failure.

**3. Route each output to the right validator.** A test case is a dictionary from your evaluation dataset, and its `"format"` key names the expected output type.

```python
def grade_syntax(output, test_case):
    if test_case["format"] == "json":
        return validate_json(output)
    if test_case["format"] == "python":
        return validate_python(output)
    return validate_regex(output)
```

Only `"json"` and `"python"` are matched by name. Every other value of `format` reaches the last line and is checked as a regex.

**4. Use the result.** `grade_syntax` returns the syntax score for that test case, either 10 or 0.